`evaluate-metrics` is the SuperMe skill for moments when the user asks whether a number or test result is good or real. SuperMe is a plugin in the Claude marketplace, and its listing says the skill applies even to casual questions. The examples given are "is 40% retention good for B2B", "is this A/B result real" and "what retention should we aim for".